**Sign in**, on the Claude Platform on AWS service page in the AWS Console, opens the Claude Console through AWS IAM federation. First assume an IAM role that has this permission:

```text
aws-external-anthropic:AssumeConsole
```

Then select **Admin** or **Developer** and click **Sign in**. The AWS Console issues a JWT (JSON Web Token) and redirects you to `platform.claude.com`, the address of the Claude Console.